**How soon, and how far back? Timing of Claude Enterprise activity data**

Three data sources describe Cowork and Claude Code use, and each relates to time in its own way.

*As it happens: OpenTelemetry.* Cowork's OpenTelemetry (OTEL) logging and Claude Code monitoring stream per-event telemetry to infrastructure that you run. This suits a screen that must move while people work.

*Within a minute: the Activity Feed.* This Compliance API feed of organization events makes a new event queryable within 1 minute and keeps it for 6 years. Its history begins no earlier than the first time the Compliance API was enabled, since nothing is backfilled. Organizations enrolled in Access Transparency see one exception: those events are recorded even with the Compliance API off, so a few may be dated before first enablement.

*After the fact: session transcripts.* The Compliance API session endpoints return per-session transcripts retained by Anthropic. They overlap with OTEL, which is also able to capture prompts and responses, but Anthropic recommends the Compliance API when the goal is the content of a Cowork or Claude Code session.

Suppose an engineer's Claude Code refactor went wrong yesterday on his workstation, where he was signed in with his Claude Enterprise account. The local session endpoints, which cover sessions on users' machines and in Claude add-ins, return the transcript: his prompts as `text` blocks, Claude's responses as text output only, and the tool calls with results. Every `tool_use` input and every `text` entry in a `tool_result` is truncated to 10,000 bytes by default, as is file text read through tools, so a large edit may need the higher limit of about 1 MiB each, available on request. The transcript shows what Claude was asked and returned, not the events on the workstation itself.